The design sketch for a crossword-hint service on Claude Platform lists two wishes for the same workspace. The developer wants it to keep no data, and he wants it connected to an encryption key from his own cloud account.

The second wish is customer-managed encryption keys (CMEK): he creates a key in AWS KMS, Google Cloud KMS, or Azure Key Vault, and Anthropic uses it to encrypt certain data at rest. It conflicts with the first, because on Claude Platform a workspace with a key attached must retain data.

He has to decide which wish applies to this workspace, and the time to decide is before attaching, since an attached key can't be removed or replaced. If the workspace can retain data, an Organization Admin sets up CMEK after the Anthropic account team has turned it on for the eligible organization.